Document workarounds were once how custom knowledge base applications obtained citations from Claude. On July 3, 2025, a beta feature made them unnecessary: a tool could return attributed search results, and Claude cited them automatically, matching web search in citation quality. These natural citations for retrieval-augmented generation (RAG) came from search result content blocks, which at that beta launch were switched on with the header `search-results-2025-06-09`.